Months after the first setup, a landscaping company's developer signs a replacement server certificate with the `ca.crt` kept in the project folder, and plans to rely on a few terminal commands to prove that it will work. The certificate is for an MCP tunnel in Claude Enterprise.

The OpenSSL commands that check a tunnel server certificate compare only local files. They can't show whether the certificate authority (CA) is active on the tunnel, and requests fail unless it is. Confirm that first by printing the fingerprint from the directory that holds `ca.crt`:

```bash
openssl x509 -in ca.crt -noout -fingerprint -sha256 | cut -d= -f2 | tr -d : | tr A-F a-f
```

Have an Owner find that value under **Certificates** on the tunnel's page. Skipping this step is allowed only when the CA was added earlier in the same task, which isn't this developer's case.